**The ID that sometimes isn't there**

Aisha maintains a documentation pipeline built on the Claude Agent SDK. Her script looks for an identifier after a delegated search finishes, so that it can return to the same helper later. On some runs the identifier is missing and the follow-up step has nothing to work with.

The identifier is the agent ID of a subagent, a separate agent instance invoked through the Agent tool. When a subagent completes, the Agent tool result includes a text block containing `agentId: <id>`. The exception explains Aisha's gaps: the built-in `Explore` and `Plan` agents can leave the ID out of that text.

When a subagent has to be resumed, she should use a custom agent, defined through the `agents` parameter of `query()`, or the built-in `general-purpose` subagent. Mentioning the agent by name asks for it specifically, as in "Use the endpoint-finder agent to find all API endpoints in this codebase".